**Names can differ, types and `const` cannot**

Renaming a parameter in an overriding method is harmless, but changing its type or its `const` qualifier breaks the match with the base class. Developers implementing Zoom Windows SDK interfaces should therefore compare types and `const` qualifiers against the SDK header rather than names. This rule for verifying signatures appears under error C3668 ("did not override any base class methods") in the Windows build-errors guide that ships with the Zoom plugin in Anthropic's knowledge-work-plugins repository.